The Patlytics connector, listed in the Claude marketplace, lets a user do four things from the assistant: describe an invention in plain prose and get the most relevant patents, look up any patent's claims, search the scientific literature, and pull their own organization's saved patents. Patlytics' listing says all of this happens "through structured, predictable tools (not a black box)."